A principal investigator drafting a methods paragraph asks his student whether the automated cleanup also dealt with background RNA, droplets holding two cells, dividing cells and differences between runs.

It did not. The QC workflow of the single-cell-rna-qc skill in Anthropic's bio-research plugin leaves out four steps, which its scverse QC guidelines list as advanced considerations under "Not Included in This Workflow." Each is handled by other tools. Ambient RNA correction uses SoupX, CellBender or DecontX. Doublet detection uses scDblFinder, scrublet or DoubletFinder. Cell cycle scoring uses scanpy's `score_genes_cell_cycle`. Batch correction uses Harmony, scVI or ComBat. The guidelines say doublet detection is always recommended for droplet-based data, while the other three depend on conditions in the dataset. The student's methods text should claim only cell and gene filtering unless those tools were run separately.